**Launch checklist: capping fast mode in one Claude workspace**

Fast mode has its own limiter types in Claude Platform's Rate Limits API, which is part of the Admin API and needs Admin API credentials. Work through these checks before sending a Set Workspace Rate Limits request. Setting workspace limits isn't available on Claude Platform on AWS.

1. **Confirm that the types exist for you.** A `model_group` accepts `fast_itpmca` (input tokens per minute, cache-aware) and `fast_otpm` (output tokens per minute) where the list endpoints show them for your organization.
2. **Decide whether other caps belong in the same request.** A `model_group` also takes `requests_per_minute`, `input_tokens_per_minute`, `output_tokens_per_minute`, `input_tokens_per_minute_cache_aware`, `tokens_per_minute`, and the daily `tokens_per_day`.
3. **Pick the right identifier.** One request covers one rate limit group. Its `rate_limit_id` is the top-level `id` of the organization endpoint's entry, not the `rlg_` value nested inside `group`.
4. **Compare each value with `org_limit`.** A successful response doesn't prove that your number applies. An override above the organization's limit for that limiter type is stored, but the lower of the two is enforced.
5. **Leave time.** The change takes effect within about an hour, and the previous values apply until then.

This Python SDK call assumes that step 1 found `fast_otpm` on the group, and it flags any stored value that the organization's limit undercuts:

```python
client = anthropic.Anthropic()

entry = client.organization.workspaces.rate_limits.update(
    "rlt_01NwFawrTvAijwqn8AjKVBPS",
    workspace_id="wrkspc_01JwQvzr7rXLA5AGx3HKfFUJ",
    limits=[{"type": "fast_otpm", "value": 100000}],
)

for limit in entry.limits:
    if limit.value > limit.org_limit:
        print(f"{limit.type}: enforced at {limit.org_limit}")
```